**So if I ask Claude to rearrange my week with Reclaim.ai, I get to look everything over before it lands on my calendar, right?**

That's correct, going by the Reclaim.ai listing in the Claude marketplace. It says that all calendar changes are drafted for the user to review holistically, meaning the proposed changes can be considered together as a whole. The listing also describes an option to visually see the optimized schedule before applying it. Drafting covers all calendar changes, while the visual preview is presented as optional. Among the tools that Reclaim.ai provides to Claude are get_pending_changes and apply_changes, whose names fit this sequence of drafting first and applying afterward.